Which CMA work item a sandbox pod receives is decided by one thing, the pod UID that authentication resolves. How the caller is authenticated follows the `-claim-mode` path, either claim or direct. A health check, by contrast, needs no credentials and gets a 200. Both requests have to use precisely the right path and method. The two routes are `GET /work-item` and `GET /healthz`, served over HTTPS by `cma-dispatcher` from anthropics/anthropic-cli.